An in-house M&A lawyer has sent the customer contracts from a deal's virtual data room (VDR) to an outside extraction tool and now wants one document showing what happened to that batch. The ai-tool-handoff skill, part of the corporate-legal plugin in Anthropic's claude-for-legal repository, produces an "AI Tool Handoff Summary" for each document category. The template opens by recording which tool was used (Luminance or Kira), how many documents were processed, and which clause types were targeted:

```markdown
## AI Tool Handoff Summary — [Category]

**Tool:** [Luminance / Kira]
**Documents processed:** [N]
**Extraction targets:** [clause types]
```

Two sections follow this header. The QA section covers how the tool's output was checked, and the Results section tallies the clauses found. As with every output of the plugin, the summary is a draft for attorney review.